`--font-display`, `--font-body` and `--font-mono` are the three type tokens in the artifact style guide of Anthropic's Small Business plugin, and each has a fixed role on the HTML pages that skills produce. `--font-display` is for page titles and section headers only, at weight 600 with `text-wrap: balance`, and is never used for body copy. `--font-body` covers everything read as prose. `--font-mono` sets every number that sits in a column, such as currency, counts and dates in a table, and is paired with `font-variant-numeric: tabular-nums`.